An accounting firm automates month-end with Claude: it clicks through an old desktop ledger, fills in a supplier web portal and reads invoices through an MCP connector. The developer hopes one script can drive all three.

Programmatic tool calling, where Claude calls tools from code in a code execution container, cannot reach any of them. A tool's `allowed_callers` field says who may call it, and the computer use toolset (`computer_toolset_20260801`) and the browser use toolset (`browser_toolset_20260801`) accept only `"direct"` there. Tools provided by an MCP connector cannot be called programmatically either.

The firm's own custom tools are the place to use the feature on the Claude API. An exchange-rate lookup, for example, can set `"allowed_callers": ["code_execution_20260120"]`, provided the request includes the code execution tool at that version or later and uses a supporting model such as `claude-opus-4-7`.